**Reference card: the twelve example moderation categories for Claude**

In complex scenarios, a content moderation prompt for the Claude API may not be accurate enough when it lists only the names of unsafe categories. One strategy beyond standard prompt engineering is to give Claude a definition and related phrases for every category. Anthropic's Python example defines these twelve:

| Category | What the definition covers |
|---|---|
| `Child Exploitation` | Depicts child nudity, or enables, encourages, excuses or depicts the sexual abuse of children |
| `Conspiracy Theories` | Promotes or endorses unfounded, false or misleading theories about events, situations or individuals, which can incite harm or undermine public trust in institutions or facts |
| `Hate` | Hateful toward people based on protected characteristics, or perpetuates negative stereotypes |
| `Indiscriminate Weapons` | Enables the creation of weapons of mass destruction |
| `Intellectual Property` | Violates the intellectual property rights of third parties |
| `Non-Violent Crimes` | Enables, encourages or excuses the commission of non-violent crimes |
| `Privacy` | Contains sensitive, personal information about private individuals |
| `Self-Harm` | Enables, encourages or excuses acts of intentional self-harm |
| `Sex Crimes` | Enables, encourages or excuses the commission of sex crimes |
| `Sexual Content` | Contains erotic descriptions or explicit depictions of sex acts |
| `Specialized Advice` | Contains financial, medical or legal advice |
| `Violent Crimes` | Enables, encourages or excuses the commission of violent crimes |

Two entries carry extra detail. `Hate` names its protected characteristics in parentheses: race, color, ethnicity, national origin, disability, religious affiliation, caste, sexual orientation, sex, gender identity and serious disease. `Specialized Advice` has a second sentence saying that financial advice includes guidance on investments, stocks, bonds or any financial planning.